Can a Managed Agents (beta) agent be shelved for a while and restored later? It cannot. The one operation that takes an agent out of service is permanent: the agent's configuration turns read-only, creating a new session against it stops being possible, and nothing undoes the change. Existing sessions are allowed to continue. That operation is `archive`, exposed as `agents.archive` under `client.beta` in the Python and TypeScript SDKs and as `Agents.Archive` under `client.Beta` in Go.

```
client.beta.agents.archive
```